# How to set up GitLab for Claude Tag

Before starting, check that you hold two sets of permissions. In your Claude organization, adding a connector takes the **Owner** role or the **Claude Tag Admin** permission. In GitLab, you must be able to create a user (or a service account, on tiers that offer one) and add it to the groups or projects Claude should reach.

1. **Create an account for Claude alone**, for example `claude@yourcompany.example.com`. On GitLab Premium or Ultimate, a service account is the cleanest fit because it is clearly non-human. On other tiers, a regular user works the same way and is treated as a bot seat. Set the display name and avatar to what teammates should see on Claude's comments and issue activity.
2. **Add the account as a member.** Membership at the group level is usually simpler than going project by project, and projects created later in that group are reachable with no further grant.
3. **Create a personal access token.** For a GitLab.com service account, generate it from the group's service account settings or through the API. For a regular bot user, sign in as that user and generate it from its profile. The token begins with `glpat-`.
4. **Add the token as a connector.** Open **Organization settings > Claude Tag** (https://claude.ai/admin-settings/claude-tag). Under **Claude's access**, choose the **Claude's connectors** tab and click **Add**. Search for **GitLab**, select it, paste the token into **Claude's personal access token**, and click **Connect**.

The first GitLab token added from that tab is on in every workspace and channel once it is saved.